**camelCase inputs for TRES Finance rollup queries**

`internalAccountId` and `balanceFactor` show the required style: variable keys and nested input fields in these GraphQL calls are written in camelCase, and snake_case is never to be used for them. Uncertain queries should pass through `validate_query` before being run, and running them is done with the `execute` tool of the TRES Finance MCP connector. These conventions come from tres-rollup-rules, the rollup discovery skill of the TRES Finance plugin for Claude Code.